**Does the Admin API create the encryption key for me?**

*I heard Claude Platform's Admin API handles CMEK, so I figured I could skip our cloud's key service entirely.*

You still need the key service. With customer-managed encryption keys (CMEK), you create the key yourself in AWS KMS, Google Cloud KMS, or Azure Key Vault, and it stays under your control. On Claude Platform, the Admin API is one way to handle the next part: adding that encryption key and attaching it. Setup on Claude Platform requires the Organization Admin role. Review any script closely before running the attach step, because an attached key can't be removed or replaced, and a workspace with a key must retain data.